With one hour left before a demo, Marek has to decide where to improve his restaurant-supply assistant, which uses tools through the Claude Messages API. Each tool currently carries a five-word label such as "Looks up stock levels now."

A tool definition, the JSON that tells Claude a tool exists, has four parts: `name`, `description`, `input_schema`, and the optional `input_examples`. Of the four, the `description` does the most, so the hour belongs there. Marek should aim for at least three to four sentences per tool, and more if the tool is complex:

```text
Returns the current stock count for a single product in the
warehouse. Use this only when the user asks whether a specific
product is in stock. The product_code parameter is the code printed
in the catalog. This tool does not return prices or delivery dates.
```

His ordering tool, which takes many parameters, deserves a longer description than that.